Ben upgrades the package behind his beta plugin-publishing tool, and the C# compiler reports a screenful of missing types and members. He suspects a broken install, but the names have simply changed.

Anthropic C# SDK 13.21.0 (2026-12-14) added plugins outside beta and renamed things for beta callers. The errors and details types for `plugin_name_taken`, `registration_pending`, `scan_failed`, `scan_pending`, `skill_name_taken` and `unsupported_charset` lost their Beta prefix and moved out of the beta namespace. Plugin types that had been nested under each use became shared named types.

Spelling changed too. Names for the gitlab marketplace source and the cli component type took each language's spelling of GitLab and CLI. Names with the word sha took its spelling of SHA: `commit_sha` and `last_sync_read_sha` on plugin marketplaces, and `sha` on the beta Managed Agents commit checkout. Ben updates prefixes, namespaces and spellings accordingly.